**Briefing: when CAD is out of reach in Claude for Manufacturing**

*Subject.* The limits of the Fusion connection in the Claude for Manufacturing plugin (repository anthropics/claude-plugins-official), as set out in its reference file `cad-adapter.md`.

*What the connection does.* It performs real-time modeling and command-based operations on live geometry, meaning whichever design is open in the Fusion desktop app at that moment.

*What it cannot do.* Fusion's web client is not supported at all. There is also no server-side fetch path, so a document that is not open on the user's machine cannot be reached.

*If the document is closed.* The adapter instructs Claude to "say so and stop". A closed document counts as a precondition that has not been met yet. It is not a degraded mode for which Claude should seek a workaround.

*If the plant uses other CAD software.* The plugin offers no fallback backend. SolidWorks, Creo, NX and Inventor currently have no connector, and plants on those systems use the paths that do not require CAD.

*If a customer sends a STEP file.* The `rfq-to-quote` skill has a path, C1, that imports such a file into Fusion, and that path is unverified. Two alternatives cover the cases where the import fails or Fusion is not connected. The skill can read the STEP file as text without CAD and label the result unverified, or it can accept a feature list entered by hand.